A veteran enrollment specialist fears two things about an AI assistant fielding her team's questions: that it will guess when it doesn't know, and that she will keep answering the same question forever. Medallion CTO Armaan Sarkar described how Claude Tag, Claude working as a teammate in Slack, handles both when engineers ask about payer rules: "When it isn't confident, it tags in the right expert, and their response becomes the basis for future answers on related topics." By his account, a low-confidence question goes to a human expert in the channel, and that expert's reply is then reused when related questions come up. The quotation appears in Anthropic's September 14, 2026 article "How healthcare organizations use Claude Tag."